**Using AWS credentials to create a Managed Agents vault**

A team working with an AWS access key, secret key and session token creates a vault (the Managed Agents beta store of credentials for agents) with a SigV4-signed curl request. The keys go in `--user`, the token in `x-amz-security-token`, and the workspace in `anthropic-workspace-id`.

```bash
curl https://aws-external-anthropic.$AWS_REGION.api.aws/v1/vaults \
    -H 'Content-Type: application/json' \
    -H 'anthropic-version: 2026-10-21' \
    -H 'anthropic-beta: managed-agents-2026-04-01' \
    --aws-sigv4 "aws:amz:$AWS_REGION:aws-external-anthropic" \
    --user "$AWS_ACCESS_KEY_ID:$AWS_SECRET_ACCESS_KEY" \
    -H "x-amz-security-token: $AWS_SESSION_TOKEN" \
    -H "anthropic-workspace-id: $ANTHROPIC_AWS_WORKSPACE_ID" \
    -d '{"display_name": "Example vault", "metadata": {"environment": "production"}}'
```

This is the Claude Platform on AWS form of the Create a Vault endpoint.